A clinic director worries about what happens when the clinic's research database comes back nearly empty on a narrow point of law. She doesn't want the gap quietly patched with weaker material that looks just as solid.

The memo skill in the legal-clinic plugin of Anthropic's claude-for-legal repository has a rule for this, called "No silent supplement". If a query to a configured research tool returns few or no results for a rule the memo needs, the skill tells Claude to say so and stop. Claude is not to fill the gap from web search or from model knowledge without asking first. The decision on whether to accept lower-confidence sources belongs to the supervising attorney. Under the rule, a thin search on the narrow point produces a report and a question for the people running the case.